No error, no second model, just the first refusal: this outcome has several possible causes on the Claude API. The refusal's category may be one that's excluded from server-side fallback, or no model may be recommended for it. The recommended models may all be ones you can't access, which get dropped without an error. It's also possible that the model you requested has no fallback models, so it ran alone. All of these are normal results of default routing, the `"default"` value of `fallbacks` in the `server-side-fallback-2026-07-01` beta.